An agent on Claude Fable 5.1 sits waiting for a person to approve its next step, and its 5-minute prompt cache entry is close to expiring. To save the entry, the application sends the last request again, unstreamed and with `max_tokens: 0`, leaving the marker as it was:

```json
"cache_control": {"type": "ephemeral"}
```

That repeat is a keep-alive, and it works the same way on Claude Fable 5.2, Claude Mythos 5.2 and Claude Mythos 5.1. If the request relies on `output_config.format` (structured outputs) or runs in Message Batches, choose the 1-hour TTL (time-to-live) instead.